**Choosing a tool name by naming a Java class**

To expose a tool as `count_words` through the Claude Java SDK's beta tool runner, the helper that automates tool calls, name its input class `CountWords`, since the SDK snake-cases the class name. The same class is also the basis for the JSON schema and for parsing the arguments, and the resulting tool carries `strict: true` (strict tool use). All of this applies to tools defined as a `BetaRunnableTool`.

```java
@JsonClassDescription("Count the words in a text")
static class CountWords {
    @JsonPropertyDescription("Text to count")
    public String text;
}

BetaRunnableTool countWords = BetaRunnableTool.of(
    CountWords.class,
    input -> BetaToolResultBlockParam.Content.ofString(
        String.valueOf(input.text.split(" ").length)));
```